**Worked example: a cited answer about order tracking**

The Claude Cookbook's Citations notebook, written in Python with `claude-sonnet-5-5`, has a support bot for the made-up company PetWorld. Every help center article becomes a document block with `"citations": {"enabled": True}`, which turns on the Claude API citations feature. The call to `client.messages.create` sets `max_tokens=2048` and a `system` prompt, and it sends two user messages, the documents first and the question second:

```python
messages=[
    {"role": "user", "content": documents},
    {
        "role": "user",
        "content": [{"type": "text", "text": f"Here is the user's question: {QUESTION}"}],
    },
],
```

The customer has just checked out and asks where the order tracking number is. The notebook's printed response has three text blocks. The first and third have no citations. The middle block, which explains that a tracking number arrives by email once the order ships, has two. The first of them is printed as:

```json
{
  "type": "char_location",
  "cited_text": "Once your order ships, you'll receive an email with a tracking number. ",
  "document_title": "Order Tracking Information"
}
```

The `char_location` type appears because the article is a plain text document.

The system prompt contained no instruction to quote the articles. A prompt-based citation technique often does require Claude to output full quotes, which raises output tokens and therefore cost. Here the supporting sentences came back as structured data.

An interface can turn that data into numbered markers such as [1] and [2] after the middle block, followed by a reference list that pairs each cited text with its document. The same data can drive links to the article or highlight the cited sentence in context.